One calendar reminder, titled "Claude end of life," is all the planning a car-rental company has done for its damage-report assistant. The assistant sorts reports with `claude-haiku-4-5-20251001` and writes customer letters with `claude-sonnet-4-6`, both through the Claude API.

A single reminder cannot cover both. Deprecation and retirement of Claude models are scheduled per model ID, and every ID has a distinct schedule of its own. The form of the ID makes no difference. The dated ID of Claude Haiku 4.5 has one schedule, and the dateless ID of Claude Sonnet 4.6 has another.

The developer should create one tracking entry for each ID in use and plan each migration separately. The dateless one needs this attention just as much: `claude-sonnet-4-6` is a fixed snapshot, so it will not roll forward to a newer model on its own.